Claude may ask to open or edit a path where no file exists. In an application built on the Claude API's text editor tool, `str_replace_based_edit_tool`, the right reply is a `tool_result` that says so. The block carries the ID of Claude's call in `tool_use_id`, sets `is_error` to `true`, and states the file-not-found error in `content`:

```json
{"type": "tool_result", "tool_use_id": "toolu_01A09q90qw90lq917835lq9", "content": "Error: File not found", "is_error": true}
```

The same response suits both cases, viewing a nonexistent file and modifying one.